An employment counsel has just submitted a batch of documents for an open investigation and asks a colleague what she should expect to see once the processing ends. She also keeps track of which sources have been covered and does not want that list to fall behind.

She ran `/employment-legal:investigation-add`, a skill of the employment-legal plugin in Anthropic's anthropics/claude-for-legal repository. After processing, the skill tells Claude to show two things: the surface ratio and the list of surfaced items, which are the significant items it brought up from the batch. The rules for the surface ratio are kept in the `internal-investigation` reference skill.

One more step is conditional. If the new data covers an item on the investigation's sources checklist, the skill tells Claude to prompt her to update that checklist. The instruction is to prompt the user, and it applies only when an item is covered.